**What happens in my Go loop if Claude's response says `tool_use` but I find nothing to execute?**

Without a guard, the loop would append a user message with no content and send it. This case is rare, but a Claude API response can carry the `tool_use` stop reason and still contain no tool call. In a manual loop with the Claude Go SDK, the pass over `resp.Content` then collects zero results. Check the slice length and leave the loop before appending anything:

```go
if len(toolResults) == 0 {
    break
}
messages = append(messages, anthropic.NewUserMessage(toolResults...))
```

Placement matters. The check sits after the tool calls have been processed and before `anthropic.NewUserMessage` wraps the results, so an empty user message never enters the history.